The workflow of the `memo` skill in Anthropic's legal-clinic plugin (anthropics/claude-for-legal) starts by framing the case's legal issues as questions. Each issue then gets an IRAC scaffold, short for Issue, Rule, Application, Conclusion. Rule blocks are marked RESEARCH NEEDED, Application consists of STUDENT ANALYSIS prompts, and Conclusion stays blank. After that, Claude is told to list strengths, weaknesses and open questions, and to add a research gaps summary.